**`wrapperType = 2` in the Android bridge of the Zoom Meeting SDK React Native wrapper**

`wrapperType = 2` is the setting that the Android bridge of the Zoom Meeting SDK React Native wrapper uses when it initializes the SDK. The bridge is the wrapper's native Android side, and the call it makes for initialization is `ZoomSDK.initialize(...)`:

```
ZoomSDK.initialize(...)   // with wrapperType = 2
```

This detail is recorded in the native bridge notes of the Zoom plugin, a partner-built Claude plugin in the anthropics/knowledge-work-plugins GitHub repository, as part of its Meeting SDK React Native reference.